The `bump-plugin-shas` action (anthropics/claude-plugins-community) begins by working through every external entry in `marketplace.json`. For each one it resolves an upstream tracking target, the commit that the entry ought to follow, and compares that commit with the pinned `sha`. By default the target comes from:

```
git ls-remote <url> HEAD
```

An entry flagged `releases-only` in the file named by the `tracking-config` input gets a different target: the commit of the latest published GitHub release.